A developer who wants Claude to help build an integration with ONLYOFFICE's developer SDKs and tools can find a collection of agent skills for that work in the Claude marketplace. The collection is packaged as a plugin called ONLYOFFICE Developer Tools. To check which skills ship in it at present, the place to look is its README, where they are listed.